A theater's PHP seating assistant has a hook that downloads the current seat map before each Claude request. Bad map data arrives in the error log under the app's own exception class, but a failed download shows up as if the Claude API were unreachable.

This follows from how the Anthropic PHP SDK treats exceptions thrown by middleware, the code it runs around each HTTP request. A PSR-18 `ClientExceptionInterface`, the HTTP client exception type, is handled as a connection error and surfaces as `Anthropic\Core\Exceptions\APIConnectionException`. The only other special case is `Anthropic\Core\Exceptions\RetryableException`, after which the SDK retries the attempt, throwing it unchanged when no retries are left. Any other exception reaches the application exactly as thrown.

To tell the two failures apart, the hook can catch the download error and throw the app's own exception class, which then passes through unchanged.